Print statements surround every Claude call in a parking-garage help kiosk's Java backend. The developer adds them when something misbehaves, rebuilds, redeploys, and later strips them out again.

The Anthropic Java SDK has logging of its own, switched on from outside the code through the `ANTHROPIC_LOG` environment variable. Setting it to `info` in the environment that launches the application enables logging:

```bash
export ANTHROPIC_LOG=info
```

When that level does not show enough to explain the problem, the value `debug` produces more verbose logging:

```bash
export ANTHROPIC_LOG=debug
```

Since the setting is an environment variable, the kiosk developer can move between `info` and `debug` without editing the Java source or rebuilding the backend.